CEAVOP is the mnemonic that the sox-testing skill in Anthropic's Finance & Accounting plugin uses for assertions. C is Completeness: all transactions are recorded. E is Existence/Occurrence: transactions actually occurred. A is Accuracy: amounts are correctly recorded. V is Valuation: assets and liabilities are properly valued. O is Obligations/Rights: the entity has rights to assets and obligations for liabilities. P is Presentation/Disclosure: items are properly classified and disclosed.